A museum's developer wants the smallest Python script that proves her audio-guide project can reach Claude Opus 5.6 through Google Cloud. Claude Models on Google Cloud (Google managed) is called from the Anthropic Python SDK with the `AnthropicVertex` client, installed by `pip install -U "anthropic[vertex]"`.

```python
from anthropic import AnthropicVertex

client = AnthropicVertex(project_id="MY_PROJECT_ID", region="global")

message = client.messages.create(
    model="claude-opus-5-6",
    max_tokens=1024,
    messages=[{"role": "user", "content": "Hey Claude!"}],
)
print(message)
```

She replaces `MY_PROJECT_ID` with her Google Cloud project ID. Setting `region` to `"global"` selects the global endpoint, and the client signs in with Application Default Credentials, which might require `gcloud auth application-default login`. For Claude Opus 5.6, the project also needs data sharing turned on or zero data retention approved for that model, or the call returns a 403 error.